**Same MCP server, same header, same model, yet images show up in one workspace and not another. Can account settings cause that?**

They can. Even with `mcp-client-2026-11-21` set, Claude's MCP connector (beta, Messages API) may omit images from remote Model Context Protocol tools when the organization or workspace uses customer-managed encryption keys, Access Transparency or zero data retention.

Compare the requests as well. Images may also be left out when the request turns on tool result clearing, or when it includes a tool or MCP server that the API recognizes as a health or finance service. These are possible causes, and the list isn't exhaustive. Whenever an image is omitted, the `mcp_tool_result` holds a placeholder `text` block and the response continues.